In one state, the downloadable Medicaid PDFs are not the real manuals. The fraud-detection skill's checklist, `state-policy/STATES.md` in Anthropic's healthcare plugin, says the true manuals there are HTML-only text on LexisNexis, cited as N.J.A.C. 10:49+. What the curl command-line client can retrieve are files at `?document=<file>.pdf`, listed behind an ASP.NET dropdown postback for 28 provider types. Those files are the NJMMIS Billing Supplements of New Jersey.